Kenji organizes hiking trips and wants an assistant to fetch forecasts for trailhead coordinates. He knows Ruby, but not how to name and describe such a tool or how to refuse an impossible latitude like 120.

The `GetForecast` class from the Model Context Protocol (MCP) weather tutorial, using the Ruby MCP SDK 1.6.0 or higher, opens with these class-level declarations:

```ruby
WEATHER_TOOL_ANNOTATIONS = {
  read_only_hint: true,
  destructive_hint: false,
  idempotent_hint: true,
  open_world_hint: true
}.freeze

class GetForecast < MCP::Tool
  tool_name "get_forecast"
  title "Get Weather Forecast"
  description "Get weather forecast for a location."
  annotations(**WEATHER_TOOL_ANNOTATIONS)
  input_schema(
    properties: {
      latitude: { type: "number", minimum: -90, maximum: 90, description: "Latitude of the location" },
      longitude: { type: "number", minimum: -180, maximum: 180, description: "Longitude of the location" }
    },
    required: ["latitude", "longitude"]
  )
end
```

Both numbers are required, and the SDK rejects an out-of-range call before his code runs. The annotations tell a host application that the tool only reads data, from an outside service. They are hints rather than guarantees, and a host should rely on them only for servers it trusts.